**Q: Is there a concrete story of Claude Tag helping Anthropic fix something, beyond looking up numbers?**

Anthropic's data team gave one in its August 13, 2026 article about its Slack data agent. A data team member asked Claude why a revenue dashboard was loading a few minutes slower than usual. Claude found that query results weren't being cached and that a bug was slowing how results reached the page. It notified the dashboard owner, who chose to fix the cache immediately and handle the bug separately. When the owner asked what else had slowed, dozens of dashboards turned out to share the caching error. Claude wrote the caching fix, the data team member reviewed it, and all impacted dashboards were at full capacity in less than an hour.